"How do the agents stay signed in through an afternoon of grading essays?" asks an engineer at a language-learning platform. Her sketch shows a new database table of long-lived renewal credentials, one per agent.

That table isn't needed. Agents in Claude Managed Agents reach her MCP server through workload authorization grants, which are in beta and available by request. A grant is a short-lived JWT that Anthropic signs and sends to her OAuth token endpoint in exchange for an access token. Renewal repeats the exchange: Anthropic signs a new grant. Her server therefore must not issue a refresh token.

What the server does owe Anthropic is the token's lifetime. Every token response should include `expires_in`, for example `"expires_in": 300`, so that Anthropic can renew the access token before it expires.